# Briefing: what the Claude Tag API refuses to change

**Subject.** Three error codes in the beta Claude Tag organization API say that an object cannot be edited through the request that was made. Two concern a Bundle, the Claude Tag object that holds Bundle Domains and grants repository access, and one concerns a Bundle Domain. All three use HTTP status 400.

**An attachment the API cannot edit.** The code `bundle_attachment_not_supported` appears when a Bundle has an attachment that this API does not support editing. The effect reaches the whole Bundle, which can then be changed only in claude.ai. The accompanying details type is `BetaBundleAttachmentNotSupportedErrorDetails`.

**A Bundle managed elsewhere.** The code `bundle_on_call` gives a different reason for a similar outcome: the Bundle is managed in claude.ai and can't be changed through the API. Its details type is `BetaBundleOnCallErrorDetails`.

**A read-only domain.** The code `domain_read_only` is narrower. It states that the Bundle Domain is read-only, and its description does not mention claude.ai. Its details type is `BetaDomainReadOnlyErrorDetails`.

**What the response contains.** None of these three details objects carries an identifier or a list. Each has one field, which repeats the code. The details for a Bundle managed in claude.ai look like this:

```json
{ "error_code": "bundle_on_call" }
```

**What it means for an integration.** A script that edits Bundles can treat `bundle_attachment_not_supported` and `bundle_on_call` together, since both point to claude.ai. It should report `domain_read_only` separately, because that code describes one Bundle Domain.